**Are prompt caching and context editing just two names for the same cost trick, or unrelated features I can ignore together?**

Neither. They are separate Claude Platform features that affect each other. Prompt caching reduces cost and latency by caching prompt prefixes. Context editing, a beta feature of the Messages API, selectively clears content such as old tool results or earlier thinking blocks from conversation history before the prompt reaches Claude. It helps with cost and limits, and it also curates what Claude receives. Context editing interacts with the prompt cache, so if you use both, plan them together and read up on that interaction in Anthropic's prompt caching guide.